Two buttons in a genealogy research app behave differently, and the developer cannot see why. "New project" produces a Claude session that sits doing nothing, while "Research this surname" produces one that is busy immediately.

Both call session creation in Claude Managed Agents, and the difference is `initial_events`, the optional list of events sent at creation. It decides the starting status:

- With a non-empty array, the agent loop starts in the same call and the session is created directly in `running`.
- With the field omitted, the session is registered in `idle`, no work starts, and the sandbox is provisioned when the session first needs it.
- An empty array is equivalent to omitting the field.

The "New project" path passes an empty list because the user has typed nothing yet, so `idle` is expected. That session waits for input, which arrives as a `user.message` event.